An agent that passes `xml` as the format to an Agent Skill script and gets back only "Error: invalid input" has lost a turn, because that text is opaque. The same failure becomes useful when the script replies `Error: --format must be one of: json, csv, table.` followed by `Received: "xml"`. The agent's next try depends directly on this wording, so authors should cover three things, namely the problem, the expected input and what to try, when writing helpful error messages.